**Agentic harness**

An agentic harness is the combination of tools, context management, and execution environment that turns a language model into a capable coding agent. Claude Code is the harness, and Claude is the model inside it. The Claude Code harness supplies five things: file access, shell execution, permission gating, memory loading, and the loop that chains actions together.